**Will the data shift between my runs?**

Fatima tests software for a living, and she distrusts before-and-after comparisons when the underlying records can change. She is about to score a sample support agent twice and asks whether both runs will face identical data.

They will, in the support-desk example of Anthropic's single-agent-loop-kit. The example's backend is the file `app/backend.py`. It is held in memory and it is deterministic, so every run sees the same orders, shipments and device logs for the made-up company Tamberwick Home. This suits the kit's method, in which each change is scored on the same eval before and after, and a subagent is removed only when the numbers say its replacement holds. When Fatima runs the eval a second time, the orders, shipments and device logs that `app/backend.py` serves will match those from her first run.